Two engineers at an online wine merchant disagree about vendor choice. They want shoppers to find bottles from loose descriptions like "earthy red for mushroom risotto," and one argues that because Anthropic's walkthrough uses Voyage AI by MongoDB, the decision is already made.

It isn't. Matching by meaning relies on text embeddings, numerical representations of text for measuring semantic similarity, and Anthropic offers no embedding model, so a Claude Platform project needs an outside vendor. Anthropic's embeddings guide demonstrates Voyage AI, but it also advises assessing a variety of embeddings vendors to find the best fit for the specific use case.

The merchant can compare candidates, Voyage AI included, on three factors: the size and domain relevance of the training data, inference performance (lookup speed and end-to-end latency), and customization options such as continued training on private data.